The single agent loop kit from Anthropic (anthropics/single-agent-loop-kit) helps consolidate specialist subagents into one agent loop, but it does not take for granted that a single loop always wins. It measures instead. Each change is scored on the same eval before it is made and after, and a subagent goes away only when the numbers say its replacement holds.